# Design Note: A Router in Front of a Customer Service Bot

**Context.** We are designing a customer service bot on the Claude API. Customer service bots, along with content generation tools, are among the applications for which a routing workflow is especially valuable, as is any application whose right answer depends heavily on recognizing the type of request. This note describes the routing architecture that we propose.

**Flow.** A router is the component that receives user input before anything else does.

1. The user's message reaches the router.
2. The router makes an initial call to Claude to categorize the message.
3. The router forwards the message to the one processing pipeline that matches the category.

**Pipelines.** A message is handled by a single pipeline and is not sent to the others. That lets us optimize every pipeline heavily for its own use case. Pipelines need not share a structure, because each can have its own workflow, prompts or tools suited to its category.

**Conditions to confirm before building.** Routing works well under four conditions, and the design depends on them:

- The bot handles diverse request types that need different approaches.
- We can clearly define categories that cover our use cases.
- Claude can perform the categorization step reliably.
- Specialized processing improves performance by enough to outweigh the overhead of the routing step.

The last condition matters because the router's Claude call comes ahead of the pipeline's own work, so we need to weigh that added step against the improvement that the specialized pipelines deliver.